`CLAUDE.md` files at and above your working directory are read by Claude Code when a session starts. Their content reaches Claude as a user message placed immediately after the system prompt; it is not embedded inside the system prompt itself. Claude Code applies no summarization and no truncation to these project instruction files. Subdirectory `CLAUDE.md` files are the exception on timing, since they load later, when Claude reads files in that subdirectory.